**Q: On .NET, how much say do I have over what the Claude tool runner sends back after my tool finishes?**

You have less than in Python or TypeScript. The C# SDK's tool runner (beta) constructs the `tool_result` block, the wrapper that carries your tool's output to Claude, on its own and gives you no hook to alter it. Modifying a result before it is appended is not currently supported, and that includes adding `cache_control` for prompt caching.

The failure path is yours to shape. Throw `BetaToolError` from inside the tool body, and the runner produces a `tool_result` with `is_error: true` and the content you supplied:

```csharp
throw new BetaToolError($"Weather service unavailable: {ex.Message}");
```

In that line, `ex` is an exception the tool body caught.